**How do I get just the new agent's ID into a bash variable, without quotes around it?**

With `ant`, the Claude Platform command-line tool, combine two global flags. `--transform` takes a GJSON path (a path syntax for selecting parts of JSON) and picks the field. `--raw-output` prints a string result without its JSON quotes. The value can then go straight into a shell variable:

```bash
AGENT_ID=$(ant beta:agents create \
  --name "My Agent" \
  --model '{id: claude-opus-5-6}' \
  --transform id --raw-output)
```

Here `id` is the whole GJSON path. Agents are a beta resource, so the command sits under the `beta:` prefix. The same pair of flags captures any single string field, and `-r` is the short form of `--raw-output`.